Push notifications in a local news app have room for a 60-character headline. The developer has Claude write the headlines as JSON and puts a length limit in the schema. One morning a longer headline comes back and is cut off on readers' lock screens.

Structured outputs on the Claude API make responses follow a JSON schema, but the API doesn't enforce string lengths, and it doesn't enforce some nonstandard keywords. Application code has to check those values. In Python, after parsing the JSON into `data`, the check is short:

```python
if len(data["headline"]) > 60:
    raise ValueError("Headline too long for a notification")
```

The gap also exists in strict tool use, the structured outputs feature turned on with `strict: true` that validates tool names and inputs against a schema. If the app gives Claude a strict tool for sending notifications, the tool's code needs the same length check on its input.